Teams that keep their work in Jira, Confluence or Compass and want Claude Code to reach it need a link between the coding tool and their Atlassian Cloud products. The Claude marketplace lists a plugin for that purpose. Its name is Atlassian MCP, and those three products are among the ones that it connects.